The Fast Decision Tree of the Zoom plugin's Probe SDK runbook, a list linking Zoom Probe SDK symptoms to causes, ends with two entries. An incomplete network diagnostic points to a timeout, domain or config mismatch. A report schema mismatch points to version drift between the docs and the installed package. The runbook is meant for use before deep debugging and belongs to the partner-built Zoom plugin in Anthropic's knowledge-work-plugins repository.